A spend limit in Claude Enterprise blocks further requests once a user hits it, but nothing already produced is lost. The request that is in flight completes. Because later requests are blocked, a multi-step Claude Code or Claude Cowork task may pause before it finishes. The user can pick the work back up as soon as an admin raises the limit, or when limits reset at 00:00 UTC on the 1st of the month.